`/marketplace/apps` and `/marketplace/apps/{appId}` are the Zoom Marketplace API paths for basic app management, according to the Zoom plugin's reference in Anthropic's knowledge-work-plugins repository. The first path lists apps with GET and creates apps with POST. The second, where `{appId}` stands for the app's ID, returns information about an app with GET and deletes the app with DELETE. Each line ends with the operation ID.

```
GET    /marketplace/apps           ListApps
POST   /marketplace/apps           CreateApps
GET    /marketplace/apps/{appId}   getAppInfo
DELETE /marketplace/apps/{appId}   deleteApp
```